**What happens to a subagent if my hook blocks its report every time? Does it loop forever?**

No, it's bounded. In Claude Code, a subagent delivers its report through the `SubagentHandback` tool. When your `PreToolUse` hook returns `"deny"` for that call, Claude Code informs the subagent that the report wasn't delivered and that it should call the tool again. It sends that message up to three times.

Should the hook continue to deny, the subagent finishes without having delivered a report through `SubagentHandback`. The conversation that was waiting for the report isn't left without an explanation: it receives a note saying that no report was delivered.